The dashboard for a car-rental chatbot shows how much of each prompt gets reused between requests. The team wrote it against the Claude API and is now adding a deployment on Amazon Bedrock. They wonder whether their length thresholds and monitoring fields carry over.

Claude prompt caching requires a minimum prefix length per model, such as 1024 tokens on Sonnet 4.6 and 4096 on Haiku 4.5. These minimums apply on every platform where the model is available. For Amazon Bedrock, however, Anthropic's docs also send users to AWS's prompt caching documentation for three things: per-model minimums, failure behavior and usage-field names.

The team should read the AWS pages before porting the dashboard. The check they rely on today, where a too-short prefix gives no error and just `cache_creation_input_tokens: 0`, involves both failure behavior and a field name, so it needs confirming there.